**Q: If my token lookup returns `None` for a Linked billing customer, the Anthropic Python SDK will just throw an auth error, right?**

Don't count on that. Given a null token, the SDK might fall back to your own credential, so a request meant for the customer could be billed to you. In Linked billing (Claude Platform OAuth beta), each customer's OAuth access token is what bills that customer, so when your lookup finds none, stop before the client is built:

```python
import anthropic

if not customer_access_token:
    raise RuntimeError("No access token for this customer")

client = anthropic.Anthropic(auth_token=customer_access_token)
```

The check belongs ahead of the `anthropic.Anthropic(...)` call, so a client with a missing token never exists.